A small command-line helper at a brewery takes several identifiers as arguments, and colleagues keep pasting them in the wrong order when they manage Claude's Slack configuration. The developer wants the helper to catch a swap before sending anything.

Prefixes make this possible. In the Claude Tag API, a beta for Claude Enterprise organizations only, each path placeholder expects one kind of ID, the same value that appears as `id` on the resource:

```python
PREFIXES = {
    "bundle_id": "capp_",      # Claude Tag Bundle
    "target_id": "btgt_",      # Bundle target
    "credential_id": "apc_",   # Bundle credential
    "domain_id": "apr_",       # domain entry
}

def looks_right(placeholder, value):
    return value.startswith(PREFIXES[placeholder])
```

This Python check runs locally. The pair most easily confused is `apc_` and `apr_`, which differ by one letter. A matching prefix shows only the kind of ID: a valid ID can still return `404`, and an invalid one returns `400`.